Jonah is three months into a career change and uses Claude Code on practice projects. Working code arrives quickly, but he wants to understand it, so he pastes a paragraph asking Claude to act as a teacher at the start of every session.

Output styles are the Claude Code feature to look at. They were released in version 1.0.81 (August 14, 2025), and that release included two new built-in educational output styles, named "Explanatory" and "Learning". Because both are built in, Jonah does not have to write an educational style himself; he can use either one in place of his pasted paragraph.

To see whether his installation is recent enough, he runs `claude --version` and looks for 1.0.81 or later.